A bakery's ordering bot is maintained by one developer who likes to script repetitive edits. For the move from 0.x to 1.x of the `anthropic` Python SDK, she has written rename rules and plans to add one more that swaps `completions` for `messages` throughout the code.

That last rule is not enough. Nearly every edit in this upgrade is mechanical, but porting `client.completions.create()` to `client.messages.create()` is the one exception, and it is a breaking change: 1.x removes the Text Completions method. Each call needs individual attention. The prompt string built from `HUMAN_PROMPT` and `AI_PROMPT` is split into `messages`, with any leading instructions moved to `system=`. The argument `max_tokens_to_sample=` becomes `max_tokens=`, and code that read `completion.completion` now reads the text blocks of `message.content`. Streaming calls that passed `stream=True` move to `client.messages.stream(...)`.